**After the migrate command finishes, am I done?**

*Ran `/claude-api migrate` in Claude Code, diff looks fine. Ship it?*

Work through the closing checklist first. `/claude-api migrate`, the `claude-api` skill's subcommand for moving a codebase to a newer Claude model, ends with a list of things for you to verify yourself. It typically has three kinds of items: integration tests, prompts that control output length, and new baselines for cost and rate limits.

For reviewing the diff, use the skill's running commentary. During editing it explains what it is changing and the reason for each change, so you can check those explanations against the code.